Some prompt content has levels, such as a collection that holds several documents. A prompt for a current Claude model (Claude Haiku 4.5 or a Claude 4.6 or later model, for instance) can express those levels by putting tags within tags: an outer `<documents>` element encloses `<document index="1">`, `<document index="2">` and so on. Whatever names a developer picks should describe their contents and be reused from one prompt to the next. These two habits, nesting and consistent descriptive naming, are the best practices for XML tags in Claude prompts.